A support lead at an online bookshop complains that Claude could use a ticket-closing tool on the team's connected server last week and now cannot. Tomás, the administrator, wants to know whether someone changed what that tool is allowed to do.

The Compliance API activity feed holds the answer in the `mcp_tool_policy_updated` activity (the `McpToolPolicyUpdated` object). It is recorded when the permission restriction for a tool on an MCP (Model Context Protocol) server was set or cleared.

```
GET /v1/compliance/activities?activity_types[]=mcp_tool_policy_updated
```

Every record has `actor`, `mcp_server_id`, `mcp_server_name` and `tool_name`, which together tell Tomás who changed the restriction on which tool of which server. Optional fields include `max_permission`, `action`, `attestations` and `created_at`. He looks for the record whose `tool_name` matches the ticket-closing tool and reads its `actor`.